**Unfamiliar captions and repeat subpoenas**

Several subpoenas from one case may be best answered with a single response strategy, so they get flagged as coordinated issuance. A third-party subpoena with a caption the company does not recognize gets different treatment: its parties are captured and it is logged as a standalone inbound item. Both instructions to Claude come from the portfolio cross-check step of `subpoena-triage`, a skill in Anthropic's litigation-legal plugin within the claude-for-legal repository.